**Q: Does the egress check for self-hosted Claude Code runners cover cloud metadata endpoints, or just 169.254.169.254?**

It covers six cloud credential addresses. The script `egress-check.sh`, which tests the runner egress rule for the self-hosted Agent Proxy (public beta), checks that port 80 is blocked on 169.254.169.254, 169.254.170.2, 169.254.170.23, fd00:ec2::254, fd00:ec2::23, and fd20:ce::254:

```bash
for a in 169.254.169.254 169.254.170.2 169.254.170.23 fd00:ec2::254 fd00:ec2::23 fd20:ce::254; do
  blocked "cloud credentials at $a" "$a" 80
done
```

The `blocked` helper prints `FAIL` when a TCP connection opens and `PASS` when it doesn't. If your cloud uses any other credential address, add it to the list, since the script tests only the addresses written there.